Dictation: what is deleted and what is kept

Dictation, the feature of the Claude mobile apps that turns a spoken prompt into text, produces two kinds of data that Anthropic handles differently on its consumer products, such as Claude Free, Pro and Max. The audio recording is deleted after the speech has been converted to text. The text of the chat is not deleted at that point. It is retained in accordance with Anthropic's retention periods.